Cutting clinicians' administrative tasks in half by the end of 2029, and improving the experience of patients and providers along the way, is a target adopted during a national provider shortage. The health system that set this 50% goal is Banner Health. Anthropic's case study frames Banner's challenge as increasing care access and capacity while letting medical professionals focus on caring for patients instead of doing data entry.